A plausible-sounding answer is not proof for Tomás, a QA engineer. After restarting his team's agent container, he wants hard evidence that it continued the old conversation instead of quietly opening a fresh one.

The evidence is the `session_id` field in the Claude Agent SDK's final result event. In the Docker tier of the Claude Cookbook notebook "Hosting your agent" (May 22, 2026), two identifiers are involved. The URL carries a session name, `demo-1`, as in `/sessions/demo-1/messages`. The SDK reports its own `session_id` in the stream.

Before `docker compose restart`, the result events showed `77597263-a169-4236-b3d4-8ec14f90fd2b`. After the restart, with `/data` kept by a volume mount, the result event showed the identical value. The server had resumed the existing session for `demo-1`. Tomás can record the `session_id` before restarting, post to the same URL afterwards, and assert that the two values match.